**Q: What JSON do I POST to change a Claude workspace's limits? Can I set two at once, and are decimals or zero allowed?**

For `POST /v1/organizations/workspaces/{workspace_id}/rate_limits/{rate_limit_id}` in the Rate Limits API, the body holds a `limits` array with one or more `{type, value}` entries. Two at once is fine as long as each entry names a different limiter type:

```json
{
  "limits": [
    { "type": "requests_per_minute", "value": 1000 },
    { "type": "output_tokens_per_minute", "value": 400000 }
  ]
}
```

To set the workspace's override for a limiter, `value` has to be an integer that is zero or greater, so zero qualifies and decimals don't. The request touches only the types it names. Here, `input_tokens_per_minute` keeps whatever value it currently has.